To enable a federation rule for workspace `wrkspc_01AbCdEfGhJkLmNpQrStUvWx` from a shell, set `FEDERATION_RULE_ID` to the rule's ID and put an `org:admin` OAuth access token, not an Admin API key, in `ANTHROPIC_API_KEY`. Then run:

```bash
curl https://api.anthropic.com/v1/organizations/federation_rules/$FEDERATION_RULE_ID/workspaces -H 'Content-Type: application/json' -H 'anthropic-version: 2026-10-21' -H "Authorization: Bearer $ANTHROPIC_API_KEY" -d '{"workspace_id": "wrkspc_01AbCdEfGhJkLmNpQrStUvWx"}'
```

The command posts a JSON body holding `workspace_id` to the Claude API's beta Add Federation Rule Workspace endpoint.